**Glossary: four `stop_reason` values and what triggers each one**

Every successful response from the Claude Messages API has a `stop_reason` field that says why generation ended. The four values below have different causes.

**`pause_turn`.** Server tools, such as web search, are run by the API in a server-side sampling loop. That loop has an iteration limit, 10 per request by default, and reaching it produces `pause_turn`. The value never marks a call to a tool that your own code runs. Such a stop is always reported as `tool_use`.

**`model_context_window_exceeded`.** Generation filled the model's context window before it used up `max_tokens`. The content is still valid, though the window limited it. Because of this value, a developer can request the largest possible output without knowing the exact size of the input. Claude 4.5 and later models can return it, and earlier models need the `model-context-window-exceeded-2025-08-26` beta header to enable it.

**`server_timeout`.** The API closed the request at or before its server timeout. This value reaches only requests that enable Resumable Messages, a beta feature that lets one turn span several requests. The `content` array holds complete blocks and nothing else, so the response counts as truncated.

**`refusal`.** Claude declined to generate a response. Safety classifiers deliver this value on a normal HTTP 200 response, which means that code watching only for errors lets it pass. In the Anthropic Python SDK, an explicit comparison catches it:

```python
if response.stop_reason == "refusal":
    print("Claude was unable to process this request")
```

A request that enables Resumable Messages follows that feature's own steps for `pause_turn`, `tool_use`, `refusal` and `model_context_window_exceeded`.